**I need to pull conversation scorecards from Zoom IQ. A teammate told me that's under the coaching scopes rather than the conversation ones. True?**

Your teammate is right. According to the classic OAuth scopes reference in the Zoom plugin (anthropics/knowledge-work-plugins), Get conversation scorecards is associated with `iq_coaching:read` and `iq_coaching:read:admin`, and both scopes also list Get conversation scorecards [Deprecated]. The descriptions separate them by reach: `iq_coaching:read` is "View your coaching information", while `iq_coaching:read:admin` is "View all coaching information". The scorecards API doesn't appear in the lists for `iq_conversation:read` or `iq_conversation:read:admin`.